Claude Security is a plugin listed in the Claude plugin marketplace, and it is in beta. Its job is vulnerability scanning and patch generation, carried out with researcher agents, which examine the code for vulnerabilities, and adversarial validation. The plugin takes the vulnerability detection and patching capabilities behind Claude Security and packages them for use in Claude Code.